Marta writes a small Claude Code mod, a plugin built on a hooks module, for her own use at an organization under HIPAA. One of its calls is refused although no deny rule was shown to match it, and she wonders why.

Two rules of the `hipaa-default` mod are relevant, and both hook the `tool.check` event. The `unread-ceiling` rule applies where `isCeilingUnread` is set, meaning the call could not be matched against the deny rules in managed settings. It refuses the same callers as the `blocked-tool` rule: a person's mod, a built-in mod, and a settings `mcp_tool` hook not known as the organization's.

If her call was a file or process call, the `direct-call` rule applies. It hooks `tool.check` where `op` is set and refuses such a call from a person's mod by those same two rules, `blocked-tool` and `unread-ceiling`.